**Q: We hired more people after setting up Claude Enterprise. Do I need to contact Anthropic to get extra seats?**

You can add them yourself if you're an Owner or Primary Owner. Once the initial setup of a Claude Enterprise organization is done, people in those two roles can self-serve additional seats. Go to Organization settings > Organization and access, find Total seats, and click "Manage" beneath it. If your role is neither Owner nor Primary Owner, pass the request to someone in your organization who holds one of them. The Help Center article "Purchase and manage seats on Enterprise plans" gives detailed guidance on seats.